**I was planning to use URL mode elicitation as the sign-in step so my client gets access to the MCP server. Is that what it's for?**

It isn't. Authorizing a client's access to a server in the Model Context Protocol (MCP) is the job of MCP authorization, a separate mechanism. URL mode elicitation, as defined in specification version 2026-07-28, is the feature by which a server points the user to an external URL, and it addresses a different need: the MCP server wants something on the user's behalf.

That something is either sensitive information, such as an API key, or authorization from a third party, such as an OAuth flow. For client-to-server access, use MCP authorization. For a server that must obtain a secret or third-party authorization for the user, use URL mode elicitation.